# Briefing: Valuation Reviewer in anthropics/financial-services

**What it is.** Valuation Reviewer is a managed-agent template that Anthropic publishes in the GitHub repository anthropics/financial-services, under `managed-agent-cookbooks/valuation-reviewer`. Its README summarizes the work in one line: "Ingests GP packages, runs valuation template, stages LP reporting." GP refers to a fund's general partner and LP to its limited partners.

**How it relates to the plugin.** A Cowork plugin named `valuation-reviewer` shares the same source. The directory described here is the other way the agent ships: it is the Managed Agent cookbook for `POST /v1/agents`.

**Where the steering events are.** For steering events, the README refers readers to the template's `steering-examples.json` file.

**Security posture.** Valuation packages that come from GPs are handled as untrusted input. The template answers this with three-tier isolation, dividing the agent into `package-reader`, `valuation-runner` / Orchestrator, and `publisher`. Of these three, `package-reader` alone touches the untrusted documents; the other two do not.

**Connection to another agent.** Valuation Reviewer can pass work to GL Reconciler. When flagged portfolio companies (portcos) need to be fed into that agent, a `handoff_request` is emitted for `gl-reconciler`, and the routing is done by `scripts/orchestrate.py` in the same repository.